**What exactly is MacOS-MCP? I saw it in the Claude marketplace and couldn't tell whether it's an app or something else.**

MacOS-MCP is an MCP server, and its Claude marketplace listing describes it in one line as a "Lightweight MCP Server for macOS desktop interaction." Its job is to act as a bridge between AI agents and the macOS operating system, so that an agent can work with the Mac desktop. The project is open source, and the listing calls it lightweight. On the marketplace page, MacOS-MCP appears with an "Add to Claude" button, followed by its key features, minimum requirements and the list of tools that it offers to an agent.